**Q: Claude Messages API, wait tool: what goes in the request after a `wait` call?**

That request carries two kinds of `tool_result`. First, the `wait` call gets a `tool_result` of its own. Second, each result that is ready goes in as a `tool_result` with the `tool_use_id` of the call that it belongs to. If two running tool calls have finished, for example, the request holds three `tool_result` entries: one answering `wait`, and one for each finished call under that call's own `tool_use_id`.

The wait tool is `WaitTool20261101`, which the model calls when it has nothing to do until a running tool call has a result. A request must declare it once `messages` holds a `tool_result` whose `status` is `running`, or a later result for the same call.